Capping the number of web searches Claude may run is possible in the Messages API, through `max_uses` on the `web_search` tool. A developer looking for the same cap in Claude Managed Agents will not find it, because web search there comes without `max_uses`, and also without `citations` and `cache_control`. Domain lists and the user's location can still be configured for an agent. They belong on the agent toolset's `web_search` entry, the location under the name `user_location`, and the Messages API takes both on its `web_search` tool.